# Worked Example: Tracing One Edit Through the Warmup

A developer has finished the guided demo in Anthropic's `agent-sdk-workshop` repository, which uses the Claude Agent SDK from Python. She wants to understand how a breakout, the workshop's assemble-from-parts kind of exercise, turns her choices into a configured agent.

She begins with the warmup, which is the demo's company-briefing agent rebuilt in breakout style:

```bash
./workshop breakout 00-warmup
```

The run feels like Stage 3 of the guided demo, as it should, because the starting config has memory, subagents and tools all enabled.

Next she makes a single change. From `TOOL_CATEGORIES`, the list of tool categories for the agent, she removes `"memory"`, and she runs the command again to look for the demo's Stage 2 behavior.

To see how a list edit can stand in for a demo stage, she opens two files side by side. One is `01-guided-demo/agent.py`, at `build_options()`. The other is `02-breakouts/_shared/agent_base.py`, at `_build_options()`. The demo's function checks three booleans and sets SDK options directly. The breakout function takes lists like the one she just edited and translates them to SDK options. Reading to the end of each, she finds one pattern with one result: both build the same `ClaudeAgentOptions` shape, the SDK options for the agent.

As a last experiment she leaves `"memory"` out, empties `SUBAGENTS`, the list of sub-agents, and re-runs to check the result against the demo's Stage 1.